Directory sync was paused during an identity provider migration at a toy distributor. Soon after, the IT team's drift checker reported that Claude's provisioning mode had changed, though nobody had edited that option.

The checker reads the Compliance API's effective organization settings endpoint (`GET /v1/compliance/organizations/{org_uuid}/settings`), whose rows show the enforced state, not the last-stored configuration. A row can therefore move when something it depends on moves:

- `sso_provisioning_mode` reports a configured SCIM (System for Cross-domain Identity Management) mode only while directory sync is enabled.
- `ip_allowlist_enabled` is `true` only while the allowlist is on and has at least one active range.
- `code_execution_network_egress_enabled` is `false` whenever code execution is off.

With sync disabled, the SCIM mode stopped being reported, which explains the alert. The checker's message should point to the dependency behind each of these rows.